Missing connector widgets, absent connector and website icons, and some file previews that don't appear in Claude Desktop are all effects of one Claude for Government setting, which makes the app go without optional features like these. It has to be turned on, because its default is off. Release 2026.11.24.1 added it to the **Config** page under the name **Block nonessential services**.